**Memo to a new teammate: the pause branch in our Go tool loop**

You asked why our Claude Messages API loop, written by hand with the Anthropic Go SDK, sometimes sends a request without adding a user message first. The cause is this fragment:

```go
pauses := 0
for {
    // resp, err := client.Messages.New(...) and the error check
    messages = append(messages, resp.ToParam())

    // print text blocks

    if resp.StopReason == anthropic.StopReasonPauseTurn {
        pauses++
        if pauses > 5 {
            log.Fatal("turn still paused after 5 resumes")
        }
        continue
    }
    pauses = 0
    // tool_use check, tool execution, tool results
}
```

A server-side tool is one that the API executes for us, such as web search or code execution. When such a tool reaches its iteration limit, the response stops with `pause_turn`. We test for that reason before any other, and `continue` sends the request again so the turn proceeds. None of our own tools run on that path, and no tool-result message is added.

Please leave the `append` where it is. It follows the error check immediately, ahead of every look at the stop reason, so the paused reply is part of `messages` by the time we re-send. Placed lower, it would be skipped by `continue`.

The counter lives outside the `for` so that it survives from pass to pass. Five consecutive resumes are allowed, and a sixth paused response in a row ends the program. One response with any other stop reason puts the count back to 0.

The fragment omits one duty. As soon as a response has a container, its ID has to be sent on every request after it. That includes the re-sent requests that resume a pause.